BlazeSQL, the product behind the Blaze SQL plugin in the Claude marketplace, is described in its listing as turning Claude into "an enterprise-ready AI Data Analyst for reliable self-service across your entire company." The listing credits three features for this: context management, observability and comprehensive access controls. The description is the listing's own claim about the product.